Attaching display text to a URL in Slack calls for a different pattern than Markdown's `[text](url)`, which is not to be used there. The URL goes first, a pipe character follows, the visible text comes last, and angle brackets enclose the whole: `<url|display text>`. This is the link format of mrkdwn, the markup Slack uses, and it is taught by the `slack-messaging` skill in the partner-built Slack plugin of the anthropics/knowledge-work-plugins repository.